Mounting is how a Claude Managed Agents memory store (beta) becomes usable in a session: the store of persistent text documents appears as a directory inside the session's sandbox. From there the agent reads and writes it using its ordinary file tools, which means the agent toolset has to be enabled at agent creation. Two setups differ. A self-hosted sandbox gets a downloaded copy that is kept in sync, not a live mount. On Amazon Bedrock there is no mounted directory, and the agent works through memory tools that the service runs.